`WebFetch`, `WebSearch`, and `Write` are three of Claude Code's built-in tools. `WebFetch` retrieves content from a specified URL, `WebSearch` runs web searches, and `Write` creates a file or overwrites an existing one. Their permission rules differ: `WebFetch` matches domains, as in `WebFetch(domain:example.com)`, `WebSearch` has no specifier and is allowed or denied as a whole, and `Write` is covered by path rules such as `Edit(/src/**)`.